To see which approval requests are waiting on them in Mitratech TeamConnect, or to locate a matter or contact and get a summary of it, users can ask Claude through a marketplace plugin. That plugin is Mitratech Legal. Its Claude marketplace listing describes both abilities and extends finding and summarizing beyond matters and contacts to other TeamConnect records.